Sofia, a DevOps engineer at a game studio, wants one command she can paste into her onboarding runbook for the day a new production team starts using Claude. The studio's access goes through Google Cloud, Anthropic managed.

The Claude API's Create Workspace endpoint, part of the beta API reference, does the job in a single `curl` call:

```bash
curl https://claude.googleapis.com/v1/projects/$ANTHROPIC_GOOGLE_CLOUD_PROJECT/locations/global/claudeOrganization/invoke/v1/organizations/workspaces \
    -H 'Content-Type: application/json' \
    -H 'anthropic-version: 2026-10-21' \
    -H "Authorization: Bearer $(gcloud auth application-default print-access-token)" \
    -d '{
          "name": "Workspace Name",
          "display_color": "#6C5BB9",
          "tags": {
            "env": "prod",
            "team": "platform"
          }
        }'
```

She sets `ANTHROPIC_GOOGLE_CLOUD_PROJECT` to the studio's project, and `gcloud` supplies the access token. Then she swaps in her own `name`, between 1 and 255 characters. The optional `display_color` must be `#` followed by six hex digits, and it represents the Workspace in the Anthropic Console. The `tags` object holds labels such as `env` and `team`.